Eddie AI's tool list in the Claude marketplace goes beyond tools named for edits, transcripts and multicam groups. The video editing plugin also lists these four:

```
detect_beats
find_stock_broll
build_document
create_recipe
```

Their names refer to beats, stock B-roll (supplementary shots), documents and recipes. The plugin's listing gives them by name only, alongside tools such as `add_captions` and `export_edit`.